Ravi already has an Amazon Bedrock upstream working in his startup's Claude apps gateway. Now he is adding Amazon Bedrock's Mantle endpoint and wonders whether he must learn a new credential format, and which identity needs the permissions.

The format is the same. The `auth` block on a `mantle` upstream is optional and takes the same keys as the Amazon Bedrock upstream's `auth` block. An empty `auth: {}` uses the AWS default credential chain.

Permissions depend on whether the upstream sets `assume_role`, the block that names an IAM role for its requests to go through. If it does, Ravi grants Mantle's IAM actions to that role. If it doesn't, he grants them to the upstream's AWS identity. The `mantle` provider needs Claude Code v2.1.283 or later on every replica, and `assume_role` on it needs v2.1.318 or later.